**Our suppliers answer RFQs however they like: one PDF, one spreadsheet, one chatty email. How does the supplier-quote-request skill in the Claude for Manufacturing plugin deal with that mess?**

Step 11 reads each returned bid, whether PDF, email, spreadsheet or pasted text, into a single supplier bid record shape defined in `shared/contracts/supplier-bid.md`, and every value keeps its source. The governing rule is "Map, never normalise". A lot price therefore isn't treated as a unit price, and a supplier's silence on the quality clauses isn't read as acceptance. When a bid ignores the mandated format, its record lists every field the supplier did not supply in `fields_missing`, and the skill drafts a restatement. You see the records in the reply as a summary table, and they are saved.